The `confidence` column in the agent inventory of Anthropic's single-agent-loop-kit states how well supported each agent's audit verdict is. A value of `high` means that the code and the traces (exports of production traces or logs) both show it. A value of `medium` means that only one of the two does, or that traffic is inferred. A value of `low` marks a guess that the agent's owner has to confirm.